A startup's only backend developer registered the company's cloud bucket with its Claude organization yesterday, and it is still waiting to be verified. He wants to finish the setup, and he asks what would happen if his script ran the same step twice.

The Claude API calls a bucket registered from the organization's own cloud account External Storage. The finishing step is Activate External Storage:

```
POST /v1/organizations/external_storage/{external_storage_id}/activate
```

For pending External Storage, this call verifies it and makes it available. For storage that is already available, active or draining, the call returns it unchanged and performs no check. A repeat run after a successful activation therefore changes nothing. It also means that he cannot use this endpoint to re-verify a bucket in one of those three states.